While debugging a food truck's route planner, a developer has the agent print the mapping service's key from inside its workspace. The output is not the key, yet the agent's calls through the mapping SDK go through.

That is how an `environment_variable` credential works in Claude Managed Agents. It lives in a vault, the store for credentials, and serves non-MCP services reached through CLIs, SDKs and direct API calls. The real value is substituted at egress, when the request leaves the sandbox (the container where the agent's tools execute). Inside the sandbox there is only a placeholder, so nothing needs fixing here.

The setup is to create the credential with `client.beta.vaults.credentials.create` and attach the vault to the session via `vault_ids`.

One exception applies: if a service sends the secret back in a response, the sandbox can see it.